**"Signaling Handshake Fails" in the Zoom plugin's RTMS Bot guide**

"Signaling Handshake Fails" is a troubleshooting entry in the RTMS Bot guide of the partner-built Zoom plugin. In the guide's flow for Real-Time Media Streams (RTMS), the bot connects to a signaling WebSocket, generates an HMAC-SHA256 signature, sends a handshake message and receives session confirmation. The symptom of failure is that the connection closes immediately after the handshake. Among the listed fixes, the guide says to verify that HMAC signature generation matches the Zoom docs and to check that the timestamp is current rather than stale.